**Q: I thought `mcpServers` in a Claude Code agent file only mattered for subagents. Is it ignored if I run that agent with `--agent`?**

It isn't ignored. The field applies in both ways an agent file can run: as a subagent, spawned through the Agent tool or an @-mention, and as the main session, launched with `--agent` or the `agent` setting. In the main-session case, inline server definitions connect at startup together with the servers from `.mcp.json` and your settings files, and the same trust rule for the agent file's folder governs them. One difference you may notice: in `/mcp`, a remote server (HTTP or SSE) that you've used before can display the `cached` status instead.